A contained first project, a walkthrough, and a scope that widens as understanding grows are the steps for bringing a new hire into a 700,000-line codebase, where results on day one are not expected. The same sequence applies to building context with Claude. That lesson, drawn from 17 years of onboarding developers and then applied to Claude Code, comes from Brendan MacLean, who maintains the Skyline protein analysis software at the MacCoss Lab.